**Can Claude Duet handle something bigger than email, like building a slide deck? Would I have to tell it which apps to open, and where does the result end up?**

Larger jobs are part of what the Claude Duet research preview does. Describe what you need, and it works out which apps to use and how much effort the job takes. Bigger results come back as files that you can review and edit, such as a slide deck, a research brief, a financial model, or a dashboard. Look for finished work in the **Make** tab. Claude Duet is available to invited users on Pro, Max, and Ultra plans in the US, India, Indonesia, Brazil, and Japan.